The same deployment of a concert-ticketing agent runs fine on one Kubernetes cluster and fails on a managed one, where in-cluster tool servers are rejected as not private. The developer suspects the cluster's internal addressing.

That suspicion fits a known cause with MCP tunnels on Claude Platform, available in research preview. The tunnel's proxy dials only RFC1918 ranges by default (`10.0.0.0/8`, `172.16.0.0/12`, `192.168.0.0/16`), and some managed distributions allocate the Service CIDR outside them. One command checks it:

```bash
kubectl get svc kubernetes -n default -o jsonpath='{.spec.clusterIP}'
```

If the returned address lies outside the private ranges, look up the cluster's Service CIDR and add it to the proxy's `upstream.allowed_ips`. Setting that key replaces the RFC1918 default, so any private ranges used by other upstream MCP servers belong in the list too.